A prompt cache write on Claude Mythos 5 is priced above ordinary input. The base input price is $10 / MTok (per million tokens). A write to the 5-minute cache is $12.50 / MTok, which is $2.50 more, and a write to the 1-hour cache is $20 / MTok, which is double the base. These prices are specific to Claude Mythos 5, a model that requires organization verification by Anthropic.